Auto-compaction is the Claude Code behavior that summarizes a session's history as the conversation grows. By default on most current models, it happens once the context nears 400K tokens. It doesn't keep a long session cheap, because usage can climb a lot before that point. Old context keeps counting toward your usage: if you fix a bug and then begin an unrelated feature in the same session, Claude re-reads the bug-fix conversation on every turn.